Making a skill by letting Claude watch the screen is impossible while the HIPAA configuration is applied to Claude Code (local mode) and Claude Cowork (local mode), since Record a skill in Cowork is unavailable. Creating skills in Claude and Cowork can be enabled, though it falls outside Anthropic's Business Associate Agreement (BAA). To allow it, a Claude Enterprise Owner goes to Organization settings > Plugins & skills, opens the "Policy" tab, and switches on two settings: Skills and User-created skills.